**`results_table()` in the Claude Cookbook cost notebook: input shape? And does `ref` choose the baseline row?**

It doesn't. In the Python notebook "Cost Optimization on the Claude API," the first row is always the cost baseline, and `ref` only sets the header text. You pass rows of `(label, trials)`, where each trial is a dict with `correct`, `n`, `per_task` and `turns`:

```python
rows = [
    ("baseline", [{"correct": 9, "n": 10, "per_task": 0.20, "turns": 40}]),
    ("variant", [{"correct": 9, "n": 10, "per_task": 0.15, "turns": 40}]),
]
results_table(rows)
```

The numbers above are illustrative. The helper averages pass rate, cost per task and request count across each configuration's trials. Every row after the first shows its cost change as the percentage `cost / base - 1`, here `-25%`, while the first row shows a dash.